An old database dump and a config file were left in a shared folder at a drone-survey company. The team rotated the encryption key of its self-hosted Claude Managed Agents deployment and considered the matter closed.

A gap remains: anyone holding the earlier encryption key and an old backup can still sign workers' tokens. The signing key needs replacing too, during the upgrade, right after the database backup.

1. Make sure that every server has stopped.
2. Run this statement in the database:

```sql
DELETE FROM store_config WHERE key = 'worker_token_key';
```

The new release creates another key when it starts.

A team that has already upgraded can still do this. Stop running work first, carry out the same two steps, and start the new release again. On Docker Compose, use the running stack's directory throughout.